The CSP `script-src` directive is the root cause that Anthropic's `build-mcp-app` skill (mcp-server-dev plugin) gives for an MCP-app widget rendering as a blank rectangle with no error. CSP stands for Content Security Policy, the set of rules the host applies to the sandboxed iframe holding the widget. Its `script-src` rule blocks esm.sh from fetching the transitive `@modelcontextprotocol/sdk` dependencies. The skill's fix is to inline the `ext-apps/app-with-deps` bundle into the widget's HTML.